**Q: I keep hearing the name Gradient Labs. What does the company actually make?**

Gradient Labs is building an AI-powered customer support platform for financial institutions. Anthropic's customer case study lists it as a small company, located in Europe, in the financial services industry, and names the Claude Platform as the product it uses. The defining trait of its platform is that it follows standard operating procedures (SOPs), the multi-step processes that financial services require, with the precision and reliability that highly regulated environments demand.